A nightly job written by a DevOps contractor keeps a local text file of every workspace it has already registered with a telemetry destination. The file exists only because she feared that sending the same workspace twice would create a duplicate.

With the Claude API, that bookkeeping is unnecessary for avoiding duplicates. The Add a Telemetry Destination Workspace endpoint, `POST /v1/organizations/telemetry_destinations/{destination_id}/workspaces/{workspace_id}`, puts one workspace on a destination's workspace list. When the workspace is already on that list, the call changes nothing and returns the existing entry, a `TelemetryDestinationWorkspace` object.

She can therefore let the job resend the same destination and workspace IDs after a timeout or on its next run. A repeated call leaves the list as it was and hands back the entry that was already there, so the text file can go.